When Claude on Amazon Bedrock halts its output because it wants one of the application's tools to be called, for instance a datetime tool to answer "What time is it?", the response reports that intent in its `stopReason` field. The string found there in this case is "tool_use". A tool use loop keeps going on that value alone and exits on any other.